With Claude's computer use tool, your application runs every screenshot, mouse, and keyboard call in an environment you control. Developers who want a full implementation to begin from can use the Docker-based one that Anthropic publishes on GitHub. To find this reference implementation, open the `anthropics/claude-quickstarts` repository and go to the directory named `computer-use-demo`.